Sometimes a customer's browser returns from the Linked billing approval flow on `auth.claude.com` and no authorization code comes with it. In this beta Claude Platform OAuth flow, your back end should verify `state` and `iss` first, and then look for a failure before it tries the code exchange. The sign of failure is a callback that carries `error` instead of a code. It means the customer's Claude organization was not connected to your user profile.